**Q: When legal teams start using Claude, who does what? I'm trying to picture how the work gets divided with the lawyers.**

Anthropic's guide "Claude for the legal industry" says the work legal teams tend to bring to Claude first is document-heavy and follows a standard shape, with human review before it ships. In that arrangement Claude takes on the drafting, so reviewers can focus on work that requires judgment. The guide's examples of such work are client counseling and final contract review. It goes on to list use cases for in-house teams and several legal practices, and it describes those lists as illustrative rather than exhaustive.